The editor of a crossword syndicate treats the Hold button like a bookmark. She presses it during clue drafting for a puzzle book, leaves for a print meeting, and returns to a job that has failed with `timeout_error`.

Hold sends `user.interrupt` to a Claude Managed Agents (beta) session, where the drafting is a dynamic workflow run: work the agent divides into phases and threads. An interrupt ends no run, though runs might pause. A paused run's lifetime might keep passing, which is how it can end with `timeout_error` while nobody is looking.

The developer should make Hold a short stop that prompts for a decision. To carry on, the app sends a `user.message` asking the agent to continue its runs. To quit, it sends a `user.message` asking the agent to stop them, and each stopped run ends with `result.type: "stopped"`.